Someone starts adding your connector in Claude, walks away in the middle of creating an account, and returns an hour later to finish. Your server saved Claude's authorization request at the start, so over 30 minutes have gone by and Claude would refuse the final redirect. Leave the redirect out and show a message asking them to connect again from Claude. This is the 30-minute lifetime of Claude's request in connector sign-up, a beta capability of signing in with Claude.